# Decision Guide: What Treatment Does This Slide Element Get?

The pitch-deck skill in the Pitch Agent plugin of Anthropic's financial-services GitHub repository tells Claude how to treat each element of an investment banking slide. In most cases Claude applies a fix itself, and in two of the cases below it turns to the user.

**Body content** gets production formatting, meaning the look of a finished slide as opposed to a template placeholder. That is typically dark text, #000000 or #333333, on a white or light background. Light or white text on a bright color in a body area shows that placeholder formatting was inherited.

**A header or accent area** may use brand colors. A table's header row takes a background shaded in the template's brand color, with bold text in white or a contrasting color.

**A consensus or total row** is made bold, given a separator line above it and shaded distinctly.

**An arrow typed as text** (→ or ⟹) is swapped for a PowerPoint shape object.

**Text still in `[brackets]`** is an unfilled placeholder, and Claude searches for all of these and replaces them.

**An empty logo spot** is filled with the logo from the task files. When no logo was provided, Claude flags this to the user.

**A calculated figure that disagrees with a source projection** is also flagged to the user for resolution. Claude shows its calculation methodology and notes the discrepancy with possible causes, such as a different base year or methodology. Both values are presented if the difference is material.